# Schema review: a table that stores Compliance API file IDs

A team proposed this table for tracking files read through Anthropic's Compliance API:

```sql
CREATE TABLE files (
  file_id  TEXT PRIMARY KEY,
  deleted  BOOLEAN  -- set to true on any 404
);
```

The review raised four problems.

**The primary key is unstable for project files.** An ID of the form `claude_proj_file_...` is replaced each time the file is saved. A row written before the last save usually gets 404 with `No file is found with the provided id.` while the file still exists. Storing the project ID lets the job call `GET /v1/compliance/apps/projects/{project_id}/attachments` for the current ID.

**Error text can't be joined to rows.** For a `claude_file_...` ID the body reads like `File not found: 0d3b8f72-6c1e-4a59-b2de-7f4c9a1e5b60`, on file and generated-file endpoints both. That value is the underlying UUID, so log the requested ID separately.

**A 404 has more than one meaning.** Either body can indicate deletion or a file that doesn't exist in an organization the key can read.

**The follow-up depends on where the ID came from.** Apply the first rule that fits:

1. An ID taken from a message's `generated_files` array: look up the originating chat.
2. A `claude_proj_file_...` ID: list the project's attachments.
3. A `claude_file_...` ID: reconcile with recent `claude_file_uploaded` or `claude_file_deleted` events in the Activity Feed, and check for the chat's `claude_chat_deleted` event too.

```sql
CREATE TABLE files (
  file_id     TEXT,
  origin      TEXT,  -- generated_files or other
  chat_id     TEXT,
  project_id  TEXT,
  status      TEXT   -- present, unknown, deleted
);
```

A `deleted` status is final for content. The feed keeps that file's activity records for the 6-year retention window, but nothing can be downloaded again.